**Q: New to Claude Code here. If I set the output token limit to some huge number, will I get replies that long?**

Not beyond what the model allows. `CLAUDE_CODE_MAX_OUTPUT_TOKENS` sets the maximum number of output tokens for most Claude Code requests, but each model has a cap, and Claude Code lowers any value above that cap to the cap itself. Both the defaults and the caps differ from model to model.

One case has fixed numbers: when Claude Code can't resolve a model ID to a model it knows, the default is 32000 output tokens and the cap is 128000. For such a model ID, this setting doubles the default and stays under the cap:

```bash
export CLAUDE_CODE_MAX_OUTPUT_TOKENS=64000
claude
```